**Q: What is `thinking.block_binding`? It appears in requests from our self-hosted Claude Managed Agents server on Bedrock, and nobody here added it.**

The server adds it because `inference.thinking_binding` (`CMA_INFERENCE__THINKING_BINDING`) defaults to `true`. With the setting on, the server sends the `thinking.block_binding` field and the `thinking-binding-controls-2026-08-01` beta. This supports sending a model's earlier thinking back with each call, so that the model keeps its reasoning.

The setting is available with `anthropic` and `bedrock`, and with `gateway` when the format is `anthropic-messages`. For `gateway`, the default is `false`. Be aware of the silent failure: wherever the setting is off or unavailable, models that omit thinking text by default lose their earlier reasoning, and no error reports it.